# Decision guide: organization files in `~/.claude` for Claude Code

If your account belongs to an organization, Claude Code may store several organization-related files in `~/.claude/`. The retention sweep, which deletes session data older than `cleanupPeriodDays`, removes none of them. Use the cases below to decide whether what you see needs action.

**`remote-settings.json` contains only `{}`.** No action is needed. The file caches your organization's server-managed settings, and an empty object means that none are configured.

**`remote-settings.json` is missing.** It exists only when the session fetches server-managed settings, and Claude Code deletes it at logout.

**An administrator just changed a server-managed setting.** Claude Code checks for updates at startup and hourly during a session.

**`policy-limits.json` is absent on your machine but present on a colleague's.** This cache of your organization's feature policy settings appears only for some account types. Where it exists, it refreshes automatically, and `policy-limits.json.stamp.json` notes which account or API key it belongs to. Logging out deletes the pair.

**You found `remote-settings-consent.json`.** It holds a per-organization or per-gateway hash of the server-managed settings that require approval, hooks being one example, whether you approved them or Claude Code applied them without asking. It stays until you delete it.

**You're clearing out other files by hand.** Depending on the features you use, the directory holds further items beyond Claude Code's documented application data. Caches and lock files among them can go. Keep `.credentials.json` (login credentials), `agent-memory/` (subagent memory), and `jobs/` and `daemon/` (background session state).